**Organization-scoped keys and the provider's `workspace_id` argument**

Personal keys and service account keys that are scoped to the organization, not to one workspace, can manage Claude Managed Agents resources through the Anthropic Terraform provider under one condition: the provider block sets `workspace_id`. The key then acts in the named workspace.

```hcl
provider "anthropic" {
  organization_id = "00000000-0000-0000-0000-000000000000"
  workspace_id    = "wrkspc_00000000000000000000000"
}
```

On the Claude API, such a key can't manage service accounts, workspace service accounts or federation resources.